`.fileId()` is the accessor at the end of the chain that locates generated files in the Claude API Java SDK, a non-beta feature. Starting from a response block named `block`, code calls `bashCodeExecutionToolResult()`. On that result, named `r` below, it calls `content().bashCodeExecutionResultBlock()` and then `.content()`, and every item there has `.fileId()`. A complete search also checks `block.codeExecutionToolResult()`.

```java
block.bashCodeExecutionToolResult()          // gives r
r.content().bashCodeExecutionResultBlock()   // then .content()
// each item: .fileId()

block.codeExecutionToolResult()              // check this as well
```